**Claude Code Base Action and the working directory**

Running the Claude Code Base Action (`anthropics/claude-code-base-action`) in a directory is equivalent to running Claude Code in that same directory. Claude reads project-level configuration from the working directory, including `.claude/`, `CLAUDE.md`, `.mcp.json` and similar files. The action's own setup steps also run from there. The action enforces no trust boundaries, so the caller is responsible for making sure that the directory is trusted.